**I've got a report full of weak numbers and no idea where to begin. Does the Marketing plugin give a method for working through them?**

It does. The performance-report skill in Anthropic's Marketing plugin sets out seven steps:

1. **Identify** which metrics are underperforming against target or benchmark.
2. **Diagnose** where in the funnel the problem sits: impressions, clicks, conversions or retention.
3. **Hypothesize** the cause: audience, message, creative, offer, timing or technical.
4. **Prioritize** the fixes with the biggest impact for the least effort.
5. **Test** with an experiment designed to validate the hypothesis.
6. **Measure** whether the change improved the metric.
7. **Scale or iterate**: roll out wins broadly, and iterate on inconclusive or failed tests.